**Lab: turning four plain questions into usage queries**

In this lab you keep one cURL skeleton and change only its query string. The target is the usage endpoint of Claude's legacy Usage and Cost API, so you need a Claude Console organization and an Admin API key. (The beta Usage and Cost Analytics API is the one to pick for new integrations.)

**Question 1: What did each model use per day in the first week of January 2025?** Group by model and use daily buckets, the fixed intervals chosen with `bucket_width`.

```bash
curl "https://api.anthropic.com/v1/organizations/usage_report/messages?\
starting_at=2025-01-01T00:00:00Z&\
ending_at=2025-01-08T00:00:00Z&\
group_by[]=model&\
bucket_width=1d" \
  -H "anthropic-version: 2026-10-21" \
  -H "x-api-key: $ANTHROPIC_ADMIN_KEY"
```

**Question 2: How much of that came from two particular keys in two workspaces?** Keep the dates and add one parameter per ID. Repetition is how a request names several keys and workspaces at once.

```text
api_key_ids[]=apikey_01Rj2N8SVvo6BePZj99NhmiT&api_key_ids[]=apikey_01ABC123DEF456GHI789JKL&workspace_ids[]=wrkspc_01JwQvzr7rXLA5AGx3HKfFUJ&workspace_ids[]=wrkspc_01XYZ789ABC123DEF456MNO
```

**Question 3: How did batch usage of `claude-opus-5-6` move through January 15?** Shrink the window to that day, filter on model, service tier, and context window, and bucket by hour.

```text
starting_at=2025-01-15T00:00:00Z&ending_at=2025-01-15T23:59:59Z&models[]=claude-opus-5-6&service_tiers[]=batch&context_window[]=0-200k&bucket_width=1h
```

**Question 4: Is traffic routed to the geos that our data residency controls specify?** Choose the window to check and group on two dimensions with `group_by[]=inference_geo&group_by[]=model`. To look at one geo, use `inference_geos[]=us&group_by[]=model`. That filter has three valid values, so try `global` and `not_available` after `us`. The last one selects models released before February 2026, which don't support the `inference_geo` request parameter.